A middle-office operations team at an investment firm can put AI to work on four main jobs: getting a brief ready before the market opens, checking reports, notices and confirms (confirmations of trades) against the firm's own records, triaging shared inboxes through an agent, and reconciling positions while investigating the breaks, or mismatches, that appear. These four make up the main operations use cases in "The AI Investment Firm", a guide published by Anthropic.